A QA engineer, Sofia, is writing offline tests for a tool that looks up people in her employer's Anthropic organization. Her mock data uses a numeric ID and a date like "Oct 30", and she suspects that real replies look different.

The example response of the Claude API's Get User endpoint (`GET /v1/organizations/users/{user_id}`, in the beta organization API) makes a better fixture:

```json
{
  "id": "user_01WxYzAbCdEfGhJkMnPqRsTu",
  "added_at": "2024-10-30T23:58:27.427722Z",
  "email": "user@example.com",
  "name": "Jane Doe",
  "role": "admin",
  "type": "user"
}
```

Here `id` is a string that starts with the prefix `user_`, and `type` is `"user"`. The `added_at` value is a timestamp, `2024-10-30T23:58:27.427722Z`, with six fractional digits after the seconds. The `role` of this sample member, Jane Doe, is `"admin"`. Sofia replaces her numeric ID and informal date with these formats.